**What an attach does to a workspace on Legacy ZDR**

The Admin API attach, a workspace update that links your activated Google Cloud Storage bucket for customer-owned storage, also changes a workspace's arrangement if it is on Legacy Zero Data Retention (ZDR): the workspace moves to Enterprise Frontier Safeguards (EFS, beta on Claude Platform). The request can fail with a `message` saying that the workspace can't move to your own storage. In that case, create a workspace with the bucket already attached.